**Getty Images in the Claude Marketplace**

Among the partner listings in the Claude marketplace on claude.com is Getty Images, presented under the tagline "Search, license, and use premium visuals with ease." The product behind the listing is the Getty Images MCP server, an integration that supplies a set of named tools for working with Getty Images content from inside a Claude conversation.

The listing describes three jobs. The server helps a user find a creative or editorial image or video for a project, confirm the usage rights attached to it, and license it. The content on offer is described there as premium, non-AI generated, and production-ready.

Finding content starts with search. According to the listing, the server can query the full Getty Images library of photography, illustrations, and footage. A query can be framed by keyword, event, date, or person, and the aim is to surface either imagery that matches real-world moments or imagery suited to brand-driven creative work.

Seventeen tools are listed in all. Four handle search and five relate to licensing. The remaining eight are `asset_grid_by_ids`, `build_brief`, `confirm_curated_set`, `get_comp_image`, `get_comp_video`, `get_images_details`, `get_videos_details`, and `show_selection`.

Access carries a precondition. A user must already hold a Getty Images Premium Access subscription or Editorial Subscription permission, and the listing sends any questions to the user's Getty Images representative.